`permissions.disableBypassPermissionsMode` switches off Claude Code's `bypassPermissions` mode, the permission mode in which Claude Code runs everything without asking. The key takes the string `"disable"` as its only value and is unset by default.

```json
{
  "permissions": {
    "disableBypassPermissionsMode": "disable"
  }
}
```

User, project, local, and managed settings files all accept it, though it typically goes in managed settings to enforce organizational policy.